**`search_result` neighbors depend on where the block sits**

A `search_result` block, which gives Claude citable text in the Messages API, follows different mixing rules in its two locations. At the top level of a user message it can share the content array with `text`, image, document or any other content block. Inside a `tool_result`, one `search_result` commits the whole array: all remaining blocks must be the same type, or the request gets a validation error. This tool result is therefore invalid:

```json
{
  "type": "tool_result",
  "tool_use_id": "toolu_01A09q90qw90lq917835lq9",
  "content": [
    { "type": "search_result", "source": "https://docs.company.com/pricing", "title": "Pricing Plans", "content": [{ "type": "text", "text": "..." }] },
    { "type": "text", "text": "Extra note" }
  ]
}
```